The span from the first `{` to the last `}` is the wrong thing to parse in a Claude Sonnet 5.5 reply with prompt-requested JSON. The model occasionally produces a draft ahead of its final JSON, and that span would capture the two together. Parse values one at a time and keep the last. An exception applies when the answer consists of several consecutive JSON values, for instance one record per line: keep the final run of values that have only spaces, commas, or line breaks between them.